`app.py` is the file that holds the user interface in Anthropic's customer support chatbot example for Claude. Its `main()` function builds a chat screen with Streamlit, and you launch it from the command line:

```bash
streamlit run app.py
```

Because Streamlit is a Python framework, this interface layer is shown in Python only. The portable part of the example is the `ChatBot` class, which wraps the calls to the Anthropic SDK and can be rewritten in any language.